The bedrock-runtime platform, written in full as Amazon Bedrock (bedrock-runtime), gives developers token counting for Claude's Messages API through Amazon Bedrock's `CountTokens` API. Token counting estimates the input tokens in a message before it is sent. Coverage on this platform stops at four models:

- Claude Haiku 4.5
- Claude Sonnet 4.6
- Claude Opus 4.5
- Claude Opus 4.6

Other models, such as Claude Opus 4.7 or Claude Opus 5.6, are not on the bedrock-runtime token counting list.